**Identifying the CA that will be revoked on an MCP tunnel**

At the end of a certificate authority (CA) replacement on a Claude Enterprise MCP tunnel, an Owner revokes the CA that matches the old fingerprint, so you need that value written down beforehand. For a tunnel with a server certificate you supplied, find the CA whose signature is on the currently deployed `tls.crt` and locate its `ca.crt`. This OpenSSL pipeline, run where that file is stored, outputs the SHA-256 fingerprint in lowercase with colons removed:

```bash
openssl x509 -in ca.crt -noout -fingerprint -sha256 | cut -d= -f2 | tr -d : | tr A-F a-f
```